Three requests land on an office manager's desk in one morning. A clerk wonders whether a ten-digit provider number was mistyped, a nurse has a number and wants the doctor's details, and a director wants surgeons in California but has no numbers at all.

Claude's NPI Registry connector, which works with US National Provider Identifiers (NPIs), has three core tools, and each one matches a request:

- `npi_validate` checks an NPI number's format and check digit, which answers the clerk.
- `npi_lookup` retrieves a provider record by NPI number, which gives the nurse the credentials, specialty and practice address.
- `npi_search` discovers providers through flexible queries on name, organization, location and specialty, which serves the director.

The manager writes ordinary prompts, such as "Show me orthopedic surgeons in California with their practice addresses." License details on any record are provider-reported, and the state licensing board confirms whether a license is active.